**Sparing Claude the work of exploring a project**

Reading file after file to work out how a project is organized uses tokens in Claude Code. That exploration can be avoided by writing down the architecture, the key directories, and the naming conventions ahead of time, in a form that Claude receives at once on invocation. The feature suited to this is a skill, and one with such content might be named "codebase-overview".